Anthropic's binder-gauntlet back-tests counted labile asparagine and aspartate motifs (Asn-Gly, Asn-Ser, Asp-Gly and Asp-Ser) in the 15 reference proteins that have a complex structure. Of 31 such sites, 4, or 13%, sat in the binding interface. According to the page, a design that places one of these sites in its predicted interface carries a modification risk that touches binding. It recommends stress-testing those sites first, or designing them out while doing so is still cheap.